**Worked example: one case with three identifiers in the Trustfull connector**

Suppose an analyst holds an email address, an IP address and a phone number that belong to a single suspected fraud case, and has added the Trustfull connector from the Claude marketplace. The connector brings Trustfull's fraud intelligence and risk assessments into Claude, and it offers five tools:

```
get_product_fields_catalog
get_reason_codes_catalog
score_email
score_ip
score_phone
```

**Step 1: Submit the identifiers as a group.** The connector lets users investigate multiple identifiers together, so the analyst gives Claude all three in one request. The names of the scoring tools, `score_email`, `score_ip` and `score_phone`, line up with the three identifier types in the case.

**Step 2: Collect the results.** Through the connector, the analyst retrieves Trustfull's risk signals and reason codes. One of the two catalog tools, `get_reason_codes_catalog`, is named for those codes, and the other is `get_product_fields_catalog`.

**Step 3: Ask for an explanation.** The analyst asks Claude to analyze the findings and explain them.

**Step 4: Apply custom rules, if there are any.** This step depends on a condition: a custom risk model must be configured. Where one is, Claude can fetch that model's rules and apply them to the Trustfull results. The analyst then receives an assessment of the risk, along with an account of which rules were triggered.